A library's cataloging project lives in its own Claude workspace and plans to queue a large backlog through the Message Batches API. Its setup script asks for the workspace's caps, sees no `batch` row, and records the queue size as infinite. That reading is wrong. By default, the Rate Limits API endpoint `/v1/organizations/workspaces/{workspace_id}/rate_limits` on Claude Platform returns overrides only. When a group is absent from `data`, the workspace has no override for it at all and inherits the organization-level limits for that group. It is not unlimited.

The script can get the real number in either of two ways. In Python, `client.organization.rate_limits.list()` returns the organization's groups, including the batch group's `enqueued_batch_requests` value. Alternatively, passing `include_inherited=True` to `client.organization.workspaces.rate_limits.list(workspace_id)` returns inherited values alongside overrides.